A café owner in Bristol is refitting her premises and needs several kinds of help: new tiling, a repainted front room, shelving and a changed lock. She wonders whether one tool in Claude covers all of them. The Checkatrade plugin for Claude connects it to what the plugin's listing describes as "the UK's trusted network of vetted, reviewed tradespeople".

The trades named in that listing are plumbers, electricians, builders, handymen, roofers, plasterers, carpenters and joiners, painters and decorators, tilers, kitchen and bathroom fitters, locksmiths, gardeners and landscapers, and Gas Safe registered heating engineers, with many more trades besides. Her list maps onto tilers, painters and decorators, carpenters and joiners, and locksmiths. She gives Claude the café's UK postcode and describes each job in plain English.